The auto-paginating iterator in the Claude client SDKs follows the `next_page` cursor of a list response on the developer's behalf. Walking through every session in the beta Sessions API uses these forms:

| SDK language | Form |
| --- | --- |
| Python | `for session in client.beta.sessions.list()` |
| TypeScript | `for await (const session of client.beta.sessions.list())` |
| Go | `client.Beta.Sessions.ListAutoPaging()` |
| Java | `client.beta().sessions().list().autoPager()` |
| C# | `(await client.Beta.Sessions.List()).Paginate()` |
| PHP | `$client->beta->sessions->list()->pagingEachItem()` |
| Ruby | `client.beta.sessions.list.auto_paging_each` |

The iterator moves forward only.